**Q: What's the minimum I'd edit in an existing OpenAI integration to see how a Claude model handles our prompts?**

Three values: the API key, the base URL, and the model name. On February 27, 2025, Anthropic launched an OpenAI-compatible API endpoint that allowed developers to test Claude models in existing OpenAI integrations by changing only those three settings.

Check its scope against your code before you start. The compatibility layer supported core chat completions functionality, and Anthropic presented it as a way to test Claude models. If your integration sends chat completions requests, it matches what the endpoint was launched to handle. Anthropic documents the feature under the name OpenAI SDK compatibility.